Picking up an earlier Claude Code conversation so that new messages extend it, with the session ID unchanged, is called resuming. A brand-new session would begin with a fresh context window and none of the prior history, so resuming is the way to keep adding to the same conversation. Two command-line flags do it:

```bash
claude --resume
claude --continue
```